**What actually changes depending on how my Claude offering gets classified?**

Two things follow from it: which of your own customers (end customers) you can serve, and how many user profiles you need. An offering is promptable when end customers give Claude open-ended instructions and receive open-ended output, and non-promptable when it reliably limits one or both.

Suppose you offer Enterprise Frontier Safeguards (EFS) on Claude Platform through two products. A coding assistant is promptable, so with EFS it can serve only eligible end customers. A fraud check is non-promptable, so it can serve end customers who aren't eligible as well. The EFS rules for each classification are in Anthropic's "Requirements for promptable and non-promptable offerings."